A research librarian has already polished a prompt for tracking publishing-industry news and wants Claude to run that exact text on weekdays. She prefers entering every setting herself to talking it through.

Scheduled tasks in Claude Cowork, which repeat work on a schedule, can be set up by hand:

1. Select **Scheduled** in the left sidebar or under **Explore**. If it isn't visible, go to claude.ai/scheduled-task.
2. Select **New task > Set up manually**.
3. Enter the task name, the prompt describing what the task does, the approval mode, and the frequency, such as hourly, daily, weekly, on weekdays, or manually.
4. Optionally choose a model and a folder for Claude to work in.
5. Save the task.

She pastes her prompt and picks weekdays. She leaves the folder empty, because picking one turns on **Require this computer**, which limits runs to times when her computer is awake and Claude Desktop is open.